**Which repo, mounted where, with what token?**

Those three questions are answered for every GitHub repository that a Claude Managed Agents session (beta) mounts. In Java, the first answer is a GitHub address such as `https://github.com/org/frontend`, set with `.url(...)`. The second is a directory such as `/workspace/frontend`, set with `.mountPath(...)`. The third is a GitHub token, set with `.authorizationToken(...)`. One builder in the Anthropic Java SDK accepts all three answers, namely `BetaManagedAgentsGitHubRepositoryResourceParams.builder()`.

```java
BetaManagedAgentsGitHubRepositoryResourceParams.builder()
    .url("https://github.com/org/frontend")
    .mountPath("/workspace/frontend")
    .authorizationToken("ghp_your_github_token")
    .build()
```